# Public API and compatibility in the Anthropic TypeScript SDK

The repository anthropics/anthropic-sdk-typescript holds the official TypeScript SDK for the Claude API. Its CLAUDE.md, a context file for human and AI contributors, includes a set of client library design rules that don't depend on the language. In those rules a "helper" is hand-written public code built on the generated client.

The rules define "public" by reach. Anything a user can get to without going through a private or internal name is public, whether or not it is documented. New things therefore start private and are made public on purpose, only when users need them, because every public name has to be supported from then on.

Compatibility is judged by behavior. In the file's words, "Runtime behavior is the contract." A runtime change that users could depend on is breaking even when no signature changes and no check sees it. With a new feature switched off, the requests, responses and errors are the same as before the feature existed, and new implicit behavior ships with a way to turn it off.

Names change through deprecation. A rename or removal keeps the old name as a deprecated alias, and the deprecation names the replacement. Something that was never released gets no alias and is simply renamed. A behavior change users could depend on waits for a deprecation cycle or the next breaking release, meaning a major version, or a minor one below 1.0.

An option retired before a breaking release keeps working, is marked deprecated the way the language does it, and is removed at the next breaking release. It fails when passed only if the old behavior can't be honored at all. Breaking releases are rare and a maintainer's call, so a small, technically breaking change has its compatibility impact described in the PR instead.